**Troubleshooting: automation that broke after upgrading Anthropic's `ant` CLI (versions 2.17.0 to 2.24.0)**

*A script no longer finds the JSON of a failed request.* Version 2.17.0 (2026-12-07) moved API errors from standard output (stdout) to standard error (stderr). A script that read the error's JSON from stdout has to read stderr instead.

*A check on a plugin scan result never fires, and nothing reports a failure.* In 2.20.0 (2026-12-14), `content_scan.reason` became an enum, a fixed set of values, and those values switched from hyphens to underscores. A comparison against `credential-exposure` stops matching without any error. Compare against `credential_exposure`.

*The beta `set` command for a plugin's installation setting is missing.* The same 2.20.0 release, which brought plugins and plugin marketplaces out of beta, renamed the beta command and the beta SDK method from `set` to `update`, the name they have outside beta. It also dropped the `organization_member` variant from an installation setting's target. The absence of the `ce-plugins-2026-09-01` header on beta plugin calls is expected, since the API stopped needing it.

*Admin API keys can no longer be deleted.* Reading, updating and deleting Admin API keys arrived in 2.20.0, together with listing them, filtering the API key list by type and principal, and `key_type`. Version 2.23.0 (2026-12-21) then removed the endpoint that deletes Admin API keys.

*Code that reads a refusal's fields from `stop_details` needs a new step.* Version 2.24.0 (2026-12-22) turned `stop_details` into a union in the beta types, meaning that the value can be one of several types. Check which type it is before reading the fields that belong to a refusal.